**Q: I have one enormous contract, plus a folder of related agreements for the same client. How can Claude summarize that much material?**

Use meta-summarization, a technique shown in Python in the Claude Cookbook guide "Summarization with Claude" (published August 7, 2024). You break the text into smaller chunks, have Claude summarize each chunk separately, and then ask Claude to combine those chunk summaries into one overall summary. The method suits both of your cases: a single very long document, and many related documents such as several for one client. The guide splits its text with this helper:

```python
def chunk_text(text, chunk_size=2000):
    return [text[i : i + chunk_size] for i in range(0, len(text), chunk_size)]
```

Each resulting chunk gets its own summarization call, and a final call merges the results.